AI Fluency for Scientists (beta) on Claude Academy is divided into short lessons, each of which runs from 2 to 7 minutes. Most of the lessons are hands-on exercises that the learner carries out in Claude. One example is lesson 32, "Think more ambitiously: level up your ideas," a 2-minute exercise built around a prompt entered in Claude.